**What is MGT Quoting, and could I use it to price a policy for my own shop?**

MGT Quoting is a plugin listed in the Claude marketplace, and it is aimed at agents, not at business owners shopping for their own coverage. It lets licensed insurance agents quote MGT small-business commercial insurance while staying inside Claude. The listing states the restriction plainly: "For licensed insurance professionals only." It also warns that "Quoting output is not insurance advice." If you own a shop and hold no insurance license, the plugin is not intended for you, and the figures it produces for an agent should not be read as advice about which coverage to buy.